# Decision guide: Claude Code couldn't load your organization's settings

An organization's settings, including its server-managed settings (those an administrator maintains on a server), can be required to load before a Claude Code session begins. If Claude Code cannot load them, the session does not start and you see a message like this:

```text
Claude Code couldn't reach Anthropic to load your organization's settings (could not connect). <Organization name> requires them before a session can start.
```

Pick your response by matching the wording of the message.

**`could not connect`, or `the reply came from a network proxy, not Anthropic`.** Check your connection. On a corporate network, ask IT to allow HTTPS to `api.anthropic.com/api/claude_code/policy_limits` and `api.anthropic.com/api/claude_code/settings`. Afterwards select **Retry now** or rerun the command.

**`timed out`, `Anthropic returned an error`, or `Anthropic asked it to retry shortly`.** Let the dialog retry, or try the command later. Look at status.anthropic.com if the problem persists.

**`still loading`, or `couldn't verify your sign-in with Anthropic yet`.** Let the dialog retry or run the command again. A sign-in message that keeps returning calls for `claude auth login` in your shell.

**`Your Claude session has expired`.** Retrying is pointless, because the sign-in stored on this machine is no longer valid. Select **Sign in again**, which closes Claude Code, then run `claude auth login` in your shell. That command works even while sessions cannot start.

**`none of the settings the server returned could be applied as written`.** Ask your administrator to correct the organization's server-managed settings, and retry after that.